**`client.organization.federation.rules.workspaces` (Anthropic TypeScript SDK)**

`client.organization.federation.rules.workspaces` manages the workspaces of a federation rule in the Anthropic TypeScript SDK. Its `list` method calls GET /v1/organizations/federation_rules/{federation_rule_id}/workspaces and returns `FederationRuleWorkspacesPageCursor`. Its `add` method sends POST to the same path and returns `FederationRuleWorkspace`. Both begin with the rule ID. The `remove` method differs: its first argument is the workspace ID, not the rule ID. It calls DELETE /v1/organizations/federation_rules/{federation_rule_id}/workspaces/{workspace_id} and returns `WorkspaceRemoveResponse`.

```
client.organization.federation.rules.workspaces.list(federationRuleID, { ...params }) -> FederationRuleWorkspacesPageCursor
client.organization.federation.rules.workspaces.add(federationRuleID, { ...params }) -> FederationRuleWorkspace
client.organization.federation.rules.workspaces.remove(workspaceID, { ...params }) -> WorkspaceRemoveResponse
```